A grant writer at a small museum keeps a folder of forty budget spreadsheets on her laptop. She also has a stream of little jobs: reword a sentence, check a definition, draft a thank-you note. Her organization runs Claude Desktop on third-party (3P), and she isn't sure where each kind of work belongs.

The little jobs suit Chat, the conversational surface in Claude Desktop on 3P for quick questions and drafting. A Chat conversation gives Claude a deliberately small set of tools, such as reading files she attaches and writing drafts in a scratch directory. Claude can use those tools and nothing else on the machine.

The spreadsheet work suits a task or a Code session. Both have access to folders she grants and a code-execution environment, so Claude can work across the budget folder and run code on it.